# Briefing: Claude Fable 5 in daily work at Cursor

**Document.** On July 17, 2026, Anthropic published the customer story "Working at the frontier: How Cursor knew Claude Fable 5 was ready for the hardest 1% of problems." It centers on Nate Schmidt, the Cursor engineer who studies how frontier models succeed and fail on long-running, real-world engineering problems.

**Company.** Cursor is an AI coding agent for professional software that offers its own models along with every major frontier model. The story argues that this breadth makes Cursor an unusually neutral judge of model performance.

**Individual work.** Schmidt reported that the constant babysitting he was used to, such as restating goals, resupplying context, spelling out solutions and auditing results, stopped being necessary. "I don't feel like I have to bootstrap Claude Fable 5 to understand the world I exist in and the problem I'm trying to solve," he says. "The model just has a sense of it out-of-the-box."

**Team work.** Rewrites that had been shelved because they would cost weeks came back into focus. Schmidt says Claude Fable 5 "lets us move in search of a global optimum rather than a local one." Coordination changed too. Cursor runs lean, with few standups, and before touching shared code Schmidt now has an agent read his teammate's recent commits and flag conflicts.

**Status as of July 2026.** The team was using Claude Fable 5 to look for performance bottlenecks and user pain points without waiting for reports, and to build more sophisticated eval environments closer to reality. Schmidt planned runs lasting days to weeks to learn how long the model could manage a back-end system unattended.